**Q: How do I make Claude Code always start with fast mode off, so people have to choose it each time?**

Add `fastModePerSessionOptIn` to any Claude Code settings file:

```json
{
  "fastModePerSessionOptIn": true
}
```

Each session then begins with fast mode off, and users run `/fast` in every session where they want it. This replaces the Anthropic API default, where fast mode turned on in an interactive session persists on a supported model.

Placing the key in managed settings is more restrictive. In that case `/fast on` works only in an interactive terminal session. Everywhere else, including non-interactive mode, the VS Code extension, and cloud sessions, it's refused with a message that your organization has disabled fast mode.